Reorganizing or tidying objects is off limits in one part of a Google Cloud customer-owned storage bucket for Enterprise Frontier Safeguards (beta): the folder whose name is your Anthropic organization ID, such as `8a3f2c1e-5b7d-4e9a-a1c6-2f4e8d0b7c35`. Nothing in it should be edited, relocated or deleted, and new objects shouldn't be uploaded to it. Your team's response files are exempt, provided they are placed within that folder under `review-responses/`.